**Claude Opus 5.6 got stopped by a safety classifier midway through some tool calls. Where exactly does my note about the refusal go?**

The note is the text telling Claude Opus 5.6 that a classifier stopped its response, and its placement depends on what you kept after `stop_reason: "refusal"`.

If the stopped response stays in the conversation, send the note in a `user` message that follows it. Open that message with an error `tool_result` block for every tool call that didn't run, so two unrun calls need two such blocks. The note comes after them.

If you kept none of the stopped response, append the note as a `text` block to the end of your last `user` message instead.